The EFS terms are the agreement a company accepts before offering Enterprise Frontier Safeguards (EFS) on Claude Platform. They apply to the company's own use of EFS as well as its customers' use. An admin accepts the current version in the Verification Portal at portal.anthropic.com, on the **Enterprise Frontier Safeguards** card under **Programs**. Other terms cards in the portal concern separate terms. After accepting, the admin keeps following the card's setup steps until they lead to the Claude Console.